Sometimes a notification in a book club's embedded Zoom meeting page fires three times, and sometimes it never fires at all. The hobbyist who maintains the site can't find a pattern. The Zoom plugin in Anthropic's knowledge-work-plugins repository has an entry for this in the fast decision tree of its Meeting SDK Web Component View preflight runbook:

```
Random event behavior -> listeners attached multiple times or detached too early.
```

Listeners are the handlers that respond to SDK events, and the entry gives him two causes to look for. One is code that attaches the same listener more than once. The other is code that removes a listener too soon. Elsewhere, the runbook places handler registration with SDK initialization and listener removal at component or app teardown, so he compares his own attach and detach points with those two moments.